The Moneytree plugin for Claude names "Track spending and save" as the first benefit on its Claude marketplace listing. Moneytree, the listing says, shows users exactly where their money goes across every account. With that view of their spending, users can then cut back on the things they don't need.